Because a Claude Enterprise MCP tunnel has room for two certificate authorities (CAs), a new one fills half of that room. Check what's already there before you issue a proxy certificate yourself. An active CA that you created earlier for the same option should be used again through its `ca.crt`, with no CA creation and no adding to the tunnel. The option in question is "Your own server certificate".